To confirm that a plan's included Claude API credits have arrived, or to check their amount and when they expire, a Max, Ultra, or Team subscriber opens `platform.claude.com/spending/billing` for the linked organization. That address is the Claude Console Billing page, and the credits are displayed there under the heading **Promotional credits**.